The Claude Code Analytics API does not include usage from Claude subscription plan sign-ins. When a person signs in to Claude Code with a plan such as Pro, Max, Team, or Enterprise, Anthropic attributes that usage to the person's claude.ai organization, and this API doesn't return it. The API, which is part of the Admin API, reports only usage authenticated against the organization's Claude Console organization.